**Q: Claude Code used to draft feedback reports for me, and I'd see them as cards and in a queue under `/feedback`. How do I turn that back on?**

That feature is gone. Claude-drafted feedback was removed from Claude Code on December 7, 2026. The removal also covered the SendFeedback tool, the draft cards, and the `/feedback` queue.

You can still send feedback. At the Claude Code prompt, run:

```
/feedback
```

Then write the report yourself. The command remains the way to send a report, and what changed on that date is who writes it. Any drafts you never sent stay in `~/.claude/feedback/drafts/` as JSON files, subject to automatic cleanup.